"Transport agnostic" describes one of the key strengths of the Model Context Protocol (MCP). It means that the MCP client, which is an application's access point to tools, and the MCP server, which provides those tools, can communicate over different protocols. The protocol in use depends on the setup: standard input/output, HTTP and WebSockets are all possible ways to connect the two.